**Briefing: the agent container, its names and its logs**

*Subject:* the AWS side of anthropics/riv2025-long-horizon-coding-agent-demo, the archived long-horizon coding agent demo from AWS re:Invent 2025.

**What runs.** The agent lives in a Docker container built for ARM64 and hosted by the Bedrock AgentCore Runtime. `bedrock_entrypoint.py` is the entry point and leads to `claude_code.py`. The onboarding guide's architecture places three components below that file: `security.py`, `git_manager.py` and `github_integration`.

**What it depends on.** Four AWS services support the container. ECR stores the image, Secrets Manager and SSM Parameters are available to the running agent, and CloudWatch Logs receives output delivered via OTEL/ADOT, meaning OpenTelemetry and the AWS Distro for OpenTelemetry.

**How resources are named.** Two context variables (deploy-time settings) of the project's AWS CDK stack shape the names. `projectName`, which is `claude-code` by default, is prefixed to AWS resource names. `environment`, which is `reinvent` by default, is appended to the stack name and to secret paths. The stack is named `claude-code-reinvent`, and the ECR repository name follows the pattern `<projectName>-<environment>`.

**How logs are configured.** Two further context variables apply. `agentRuntimeId` feeds the naming of the log group, which has this form:

```
/aws/bedrock-agentcore/runtimes/<YOUR_RUNTIME_ID>-DEFAULT
```

Its default, `YOUR_AGENT_RUNTIME_ID`, is a placeholder rather than a real runtime ID. `logRetentionDays` controls how long CloudWatch retains the logs, and it defaults to `7`.